**Q: Which env vars do I need for JWT auth with the Zoom plugin's scribe skill?**

Two, and both are required. The partner-built Zoom plugin in Anthropic's knowledge-work-plugins GitHub repository lists them in the scribe skill's environment-variable reference, under JWT (JSON Web Token) authentication:

- `ZOOM_API_KEY` is the Build-platform issuer key. It is used in the token's `iss` claim, the field that names the issuer.
- `ZOOM_API_SECRET` is the Build-platform signing secret, used for `HS256` JWT generation.

The key therefore goes into the token as its issuer, and the secret is what signs the token. Neither is marked optional, so JWT authentication for the scribe skill needs real values for both.